`action` and `installation_preference` describe the change in a `plugin_installation_preference_updated` activity, which Anthropic's Compliance API returns from `GET /v1/compliance/activities` after an org admin changes a plugin's installation preference. `action` states what was done; `deleted`, for example, means that an override was cleared. `installation_preference` holds the new preference value, but it is set only when the action is an update. For delete actions it is null.